A solo founder making a recipe-planning app with Claude has set aside an afternoon to apply to Anthropic's program for early-stage founders. She wants to know whether she can get in now and, if she can't, how she will learn when to try.

She can't apply at the moment. According to the Claude Startups program page, interest in the program has been far higher than Anthropic expected, the current cohort is full, and new applications are not being accepted right now. The way to hear about the next opening is to subscribe to the Claude Startup newsletter, which announces when applications open for the next cohort. While she waits, the same newsletter carries founder stories, playbooks, and product news for startups building on Claude.